The GitHub CLI, `gh`, is how the Claude Code commands `/ship` and `/steward` reach GitHub. `/ship` opens a pull request and has Claude keep working on it from your session, which is called a watch, and `/steward` starts a watch on a pull request that's already open. Without a working `gh`, they print `GitHub CLI (gh) isn't installed` or `GitHub CLI (gh) isn't signed in`. Install `gh`, sign in from your shell, and then type the slash command again:

```bash
gh auth login
```